After letting the server judge her agent's file and shell actions, the developer of a sales follow-up assistant considers copying the same setting to its connection with an outside CRM service, just for consistency.

Claude Managed Agents treats the two cases differently. The `auto` permission policy, where the server evaluates each call and runs it, denies it or pauses for approval, is recommended for the prebuilt agent toolset. The CRM's tools come through an `mcp_toolset`, which grants access to a connected MCP server. Setting `{"type": "auto"}` there lets calls to a third-party service run with no one reviewing them.

An `mcp_toolset` defaults to `always_ask`, which pauses the session until the application sends a `user.tool_confirmation` event. Leaving that default in place is the recommendation unless the user asks for fewer approvals. Since her only motive is consistency, she leaves the CRM toolset's policy unset.